**Official MCP extensions and their prefix**

Official extensions of the Model Context Protocol (MCP) are officially developed and recommended by MCP maintainers. Under SEP-2133 (created 2025-01-21), they live in the MCP GitHub organization at https://github.com/modelcontextprotocol/ and use `io.modelcontextprotocol` as the vendor prefix, the part of the identifier before the slash:

```
io.modelcontextprotocol/oauth-client-credentials
```

SEP-2133 is a Final proposal retained as a historical record, with the current MCP specification as the authority on requirements.